An integration developer at a manufacturing company hosts two internal tool servers and wants the Claude Office add-in to reach both. One uses a fixed token and the other uses an interactive login, and she needs to know how to describe each.

The `mcp_servers` manifest key, used with the `claude-for-msft-365-install` plugin, is a JSON array of customer-hosted MCP servers that the add-in connects to directly. Every entry has the shape `{url, label, headers?, discover?}`. Including `headers` means static authentication. Leaving `headers` out triggers OAuth discovery. So her fixed-token server gets a `headers` object and the other entry has none.

Values in `url` and `headers` can pull in other config keys through templates such as `{{gateway_url}}` and `{{gateway_token}}`:

```json
[{"url":"{{gateway_url}}/deepwiki/mcp","label":"DeepWiki","headers":{"Authorization":"Bearer {{gateway_token}}"}}]
```